An enterprise whose repositories are on GitHub Enterprise Cloud with data residency can have Claude review its pull requests. To connect them, an Owner goes through the GitHub Enterprise Server admin setup and supplies the enterprise's `ghe.com` hostname. The feature doing the reviews is Code Review, offered on Team and Enterprise plans, and it works with GitHub-hosted repositories, GitHub Enterprise Server included.